**Q: I've practised long enough to distrust any flat statement that an assessment is "required." My understanding is that Anthropic's pia-generation skill has to back that up with exact authority. Is that right?**

Yes. When researching what triggers a mandatory assessment, the pia-generation skill in the claude-for-legal privacy-legal plugin tells Claude to cite the controlling statute, regulation or regulator guidance with pinpoint references. It also tells Claude to verify currency, meaning to confirm that the rule is still the operative one, and to flag uncertainty rather than guess.

The skill gives its reason for the currency check: assessment thresholds and definitions shift through new state laws, rulemaking and enforcement guidance. These instructions are part of Step 0, where Claude works out whether a Privacy Impact Assessment is needed.